On his work laptop, a backend engineer called Tobias asks the Claude Console to email him a login link, and he has his mail open in another tab of that same laptop. He wonders whether he will have to copy a code from the message back into the login page. He won't. When the login email is requested with "Continue with email" and its link is clicked on the same device, the Claude Console automatically redirects him to his logged-in Console account. The condition is the device: a verification code is generated only when the link is clicked on a different device from the one that made the request, such as a phone.